A frontend engineer building a sales report inside Claude gets a bug ticket: the list for choosing a date range opens, but its bottom half is cut off. Another tester sees it slide behind part of Claude's own interface. She has spent an afternoon adjusting stacking order in her CSS.

Her report is an MCP App, an interactive interface embedded in a Claude conversation, and both symptoms are known risks. Dropdowns, context menus and popover panels can be clipped by container boundaries, or they can create z-index conflicts with the host UI. Anthropic's design guidelines therefore say to avoid menus and popovers in MCP Apps and to prefer visible controls: segmented buttons, toggles or inline options. She can replace the dropdown with a segmented button that shows Week, Month and Quarter side by side.